A platform engineer runs a very large private plugin repository and notices that some laptops download the whole thing again, even on days when nobody pushed. She wants to understand what triggers it.

The cause is Claude Code's background auto-update, the unattended refresh that runs after a session starts when enabled. It first checks the remote for new commits, then acts on the result:

- If the marketplace checkout (the local clone) is up to date, Claude Code leaves it as it is.
- If the check finds new commits, or can't reach or authenticate to the remote, Claude Code clones the marketplace again and replaces the checkout with the new clone.

A failed check therefore triggers a re-clone too. The re-clone can time out on large repositories like hers, but when it fails, the existing checkout stays in place.